**`version` in `plugin.json`**

The `version` field in a plugin's `plugin.json` is the value Claude Code compares to decide whether an installed plugin has an update. If a plugin sets `version`, its authors must raise the value with every release. The rule matters to a Team or Enterprise organization that rolls out its own plugin through Claude Code managed settings: pushing to the repository releases the update, and the raised `version` goes in with it.